**Q: How do I add and remove people on a Zoom Phone shared line group?**

Membership takes three operations in the Zoom Phone API's Shared Line Group tag, each identifying the group by `slgId`. The partner-built Zoom plugin for Claude lists them as:

```
POST   /phone/shared_line_groups/{slgId}/members              addMembersToSharedLineGroup
DELETE /phone/shared_line_groups/{slgId}/members              deleteMembersOfSLG
DELETE /phone/shared_line_groups/{slgId}/members/{memberId}   deleteAMemberSLG
```

POST to the `members` path adds members to the group. DELETE on that same path unassigns members, in the plural. To unassign one member at a time, append that member's `memberId` and send DELETE to the longer path, which is the `deleteAMemberSLG` operation.